**`backgroundCwdHint` on `BashOutput` (TypeScript Agent SDK)**

`backgroundCwdHint` is an optional string on `BashOutput`, which the `Bash` tool returns in the TypeScript Agent SDK. It is set when a backgrounded command contained a directory-change builtin such as `cd`, `pushd`, `popd`, or `chdir`. The hint notes that the session working directory didn't change. The field requires Claude Code v2.1.210 or later.

```typescript
type BashOutput = {
  // other fields omitted
  backgroundCwdHint?: string;
};
```